**Q: I thought the artifact links in my Claude export would open for anyone, like a saved copy. One of them won't load at all. What's going on?**

They aren't saved copies. An artifact link in a Claude data export opens only when you sign in with an active Claude account that has access to that artifact. Check first that you're signed in, and with the right account.

If you are, the artifact itself may be gone. A link won't open once its artifact is no longer available.

For a copy that you keep yourself, open the artifact in Claude and then export or download it. That option may not be offered for every artifact, so use it where it's available.